**Troubleshooting: common concerns after adding Claude Tag to Slack**

Claude Tag is the product through which a team tags Claude in its Slack workspace to delegate work. The entries below match three concerns that a team might raise with the capability that addresses each.

**"The work is heading in a direction I didn't intend."**
A handoff to Claude Tag is not final. Users are able to steer the work and correct Claude Tag after delegating in Slack, so the response to a result that misses the mark is to give direction or a correction. For further guidance, claude.com has a page titled "Good habits for scoping and reviewing work."

**"We want to control how much this costs."**
Spending can be capped: Claude Tag allows a spend limit to be set. A team or organization worried about cost should look to that setting, and the claude.com page "Set a spend limit" covers it.

**"Can we connect things to it, or is the initial setup all there is?"**
Connections can be added to Claude Tag. The claude.com page "Add connections" deals with this, separately from the page "Set up Claude Tag."

**Telling the three apart.** When a complaint arrives, it helps to sort it first. A problem with one task's output calls for steering or correction by the people working with Claude in Slack. A worry about cost points to the spend limit. A question about what Claude Tag is connected to points to adding connections.